`OfUserToolConfirmation` is the Go SDK event variant that allows or denies a paused tool call in a Claude Managed Agents session. Reconnecting does not remove the need to send it. It answers paused calls on the live stream as usual, and it also answers any call in the listed history whose evaluated permission is `ask` and which has neither a confirmation nor a result. `ToolUseID` holds the paused event's ID (`paused` below).

```go
_, err := client.Beta.Sessions.Events.Send(ctx, session.ID, anthropic.BetaSessionEventSendParams{
    Events: []anthropic.BetaManagedAgentsEventParamsUnion{{
        OfUserToolConfirmation: &anthropic.BetaManagedAgentsUserToolConfirmationEventParams{
            ToolUseID: paused.ID,
            Result:    anthropic.BetaManagedAgentsUserToolConfirmationEventParamsResultAllow,
        },
    }},
})
```